**Q: When I point Claude at an uploaded file by ID, can I still name the document and switch on citations, or does the block only hold the reference?**

You can do both. In a Messages API request, a `document` content block whose `source` points to a Files API upload can also carry a `title` and enable citations through `citations: { enabled: true }`. In TypeScript, with `uploaded` being the object that `client.files.upload` returned:

```typescript
{
  type: "document",
  source: { type: "file", file_id: uploaded.id },
  title: "Q4 Report",
  citations: { enabled: true },
}
```

Mind the nesting: `title` and `citations` sit at the top level of the block, beside `source`, while `file_id` goes inside `source` together with `type: "file"`.